A security director oversees a dozen internal systems and notices that model-generated bug reports hold up well on some and poorly on others. He asks what the good ones might have in common.

One team quoted in Anthropic's "Using LLMs to secure source code", a May 27, 2026 guide to working with Claude Opus, saw a pattern across its own findings. The model performed best on systems with well-documented threat models, system design docs, requirements and constraints. A threat model here is the definition of what counts as a vulnerability for a given system. When it was well-defined, the team said, the model's findings "were exploitable 90 percent of the time."

The 90 percent figure is that one team's report and carries its condition of a well-defined threat model. Anthropic places it beside its claim that poorly understood trust boundaries are the most common cause of false positives.